The "Manage access" button on the smart reports page in Claude Enterprise controls who can run smart reports, the reports on how an organization uses Claude. It appears only for certain people: Owners, Primary Owners, and members of a custom role that holds both the Analytics permission and the Identity & Access permission. Anyone without one of these roles won't see the button.